**Strict tool use shares the JSON outputs pipeline**

Strict tool use, enabled with `strict: true` on tools in a Claude API request, guarantees schema validation on tool names and inputs. It runs on the same grammar pipeline as JSON outputs (`output_config.format`), and its data handling matches. Zero data retention (ZDR) eligibility is qualified, restrictions apply to Covered Models, and the JSON schema is cached for up to 24 hours since last use.